The storage step is the fourth and last step of the recording pipeline example in the Zoom plugin, which belongs to Anthropic's knowledge-work-plugins repository on GitHub. After the app has received a recording webhook, fetched the recording files and downloaded them, it puts them in the developer's own system and tracks their status. The example's wording is "Store in your system (S3/GCS/etc) and track status," so the storage services S3 and GCS are offered as options and not as requirements.